**Q: Blender connector for Claude: what's it good for in practice?**

Once the Blender connector is connected, Claude can take on four broad kinds of work in your open scene. It can read a complex node or modifier setup and explain it to you. It can batch-apply a change across many objects, so you don't repeat the edit by hand. It can clean out unused data. And it can write Python that adds new tools to Blender's interface. All of this goes through Blender's Python API. The connector requires Claude Desktop rather than claude.ai in a browser, because Blender must be running on the same machine as Claude.